# Permissions and Sandboxing in Claude Code

Claude Code has two control layers that work together.

**Permissions** decide which tools Claude Code may use and which files or domains it may reach. They cover Bash, Read, Edit, WebFetch, MCP, and other tools. One tool is a special case: a deny or ask rule cannot block `EndConversation` while any other tool remains.

**Sandboxing** is enforced by the operating system. It limits the filesystem and network access of shell commands, specifically those run by the Bash, PowerShell, and Monitor tools, along with their child processes. It is not a security boundary.

The layers share data. To build the final sandbox configuration, Claude Code merges paths and domains from the sandbox settings with those from the permission rules in your settings.

They also interact at prompt time. An ask rule makes Claude Code request approval, and a bare rule, `Bash` or the equivalent `Bash(*)`, covers the whole tool. With sandboxing enabled and `sandbox.autoAllowBashIfSandboxed` set to `true`, the sandbox stands in for that whole-tool prompt, so sandboxed Bash commands run without asking. Plan mode skips this substitution, and so does auto mode on v2.1.345 or later.

Three limits remain even where the substitution applies:

- A content-scoped ask rule such as `Bash(git push *)` still forces a prompt.
- Some other sandboxed commands can still go through the regular permission flow.
- Commands that won't run sandboxed, excluded commands for example, respect the bare `Bash` ask rule as usual.